In Claude's Messages API, the `web_search` and `web_fetch` tools each accept a domain list as part of the request. A developer sets `allowed_domains` on the tool so that it reaches only the listed hosts, or sets `blocked_domains` so that the listed hosts are never reached. The setting sits on the tool itself within the request. This is how the Messages API implements web domain restrictions, a feature whose status in that API is Available for all models.